A general manager wants to know which departments would get any use from Anthropic's Claude for Manufacturing plugin before she asks them to try it. The plugin has twelve skills, sorted into six groups:

- **Core (3):** `data-consolidate`, `onboarding`, `custom-connector`
- **Sales (2):** `customer-inquiry-intake`, `quote-build`
- **Quality (2):** `ncr-writeup`, `root-cause-capa`
- **Supply chain (1):** `supplier-quote-request`
- **Operations (2):** `breakdown-diagnosis`, `daily-production-report`
- **Design (2):** `design-space-explore`, `trade-study-report`

Her staff do not need to memorize these names, since describing a need is enough for the right skill to pick it up. She should also weigh the plugin's stated status: it is a reference implementation, not actively maintained or monitored, and provided AS IS without warranty.